The portfolio-rebalance-review skill in Anthropic's Claude for Financial Advisors plugin generally tells Claude to carry on with the best pass that the connected systems allow when a data source is missing. Among missing sources there is one exception. When a connected system can't return holdings, the instruction is to ask the advisor and stop rather than continue the review.